A user who limits a Tres Finance commit (an on-chain data collection run) to specific wallets needs real wallets to choose from. To supply them, the tres-data-collection-commit skill in the TRES Finance plugin for Claude Code asks Tres for `totalCount` and for each wallet's `id`, `name`, `identifier` and `parentPlatform` under `internalAccount`:

```graphql
query ListWalletsForCommit {
  internalAccount {
    totalCount
    results {
      id
      name
      identifier
      parentPlatform
    }
  }
}
```

The skill names this query `ListWalletsForCommit`.